A developer of a project-board assistant needs Claude to drag cards, fill in dropdowns, and scroll long columns. She wants to know which of her handlers must accept pixel positions, which must accept element names, and which need both.

The browser use tool on the Claude API (`browser_toolset_20260801`) fixes this per member tool. A coordinate target gives `x` and `y` in viewport pixels; a ref target names an element returned by `read_page` or `find`, such as `"ref_2"`.

- Either shape: `left_click`, `right_click`, `middle_click`, `double_click`, `triple_click`, and `hover`.
- Coordinates only: `left_click_drag` (both `from` and `target`), `left_mouse_down`, `left_mouse_up`, `mouse_move`, and `scroll`.
- Refs only: `scroll_to`, `form_input`, and `file_upload`.

Her drag handler therefore reads two coordinate pairs, and her `form_input` handler looks up an element. The two scrolling members differ: `scroll` takes a coordinate, while `scroll_to` takes a reference.